**The MCP Events extension in the Inspector**

The Events extension, identified as `io.modelcontextprotocol/events` and specified in SEP-3415, exists only on the modern MCP protocol era (revision 2026-07-28). When the MCP Inspector has a modern connection to a server advertising it, the web client displays an **Events** tab where you list event types and subscribe by poll, push or webhook. The Inspector's TUI provides an Events pane, while the CLI and mcpdo expose the `events/*` methods.